The Pennylane connector opens the following data to Claude, read-only, from the Pennylane accounting platform: company context and fiscal years; customers and suppliers; customer and supplier invoices and payments; bank transactions; the chart of accounts; journals and ledger entries; the trial balance; the income statement and balance sheet; VAT and corporate tax returns; and a 4-week change log. Each category is available only to the extent that the signed-in user can already see it in Pennylane.